To stop the Zoom Meeting SDK for Windows from opening its default meeting window, an app has to make the choice during SDK initialization. The consequence, according to the Zoom plugin for Claude, is that the SDK then creates no UI, so every part of the interface becomes the app's job. The switch for this Custom UI mode is a flag placed on the `InitParam` ahead of the `InitSDK(initParam)` call, namely `ENABLE_CUSTOMIZED_UI_FLAG`:

```cpp
initParam.obConfigOpts.optionalFeatures = ENABLE_CUSTOMIZED_UI_FLAG;
SDKError err = InitSDK(initParam);
```